**How do I stop Claude from using the Agent tool while I'm running evals on my Claude Code plugin?**

Disallow it for the eval run. Claude Code 2.1.299 (October 14, 2026) added two ways to keep specific built-in tools, such as Agent, out of runs of `claude plugin eval`. One is the `--disallow-tools` command-line flag. The other is the `disallowed_tools` field, which goes in an eval case.

Watch the spelling, because the two names differ. The flag is `--disallow-tools`, with hyphens and the word "disallow", while the case field is `disallowed_tools`, with an underscore and the word "disallowed". Agent is only one example of a built-in tool that you can exclude this way.